**Which DNS addresses must be unreachable from a sandbox, by cloud**

On the Azure side, the addresses are `168.63.129.16` for Azure's DNS and `169.254.10.10` plus `169.254.10.11` for LocalDNS on Azure Kubernetes Service (AKS). Amazon VPC's DNS is tested at `169.254.169.253` and, over IPv6, `fd00:ec2::253`. For Google Cloud's DNS it is `169.254.169.254`, and for NodeLocal DNSCache `169.254.20.10`. A self-hosted Claude Managed Agents sandbox in `closed` or `gateway` egress mode won't start if TCP port 53 is open to it at any of them, because all are targets of its startup checks.